# How to deploy a hook through Claude Code managed settings for Claude Desktop on 3P

These steps are for an administrator who wants a hook (logic that runs at a set point in a session) to apply to every user of Claude Desktop on 3P.

1. **Define the hook.** Write it under the `hooks` key of the Claude Code managed settings.
2. **Place the scripts.** Put them on the device in a location where users can't change them.
3. **Deploy to each device.** Follow the procedure for adding a key to Claude Code managed settings. New managed settings can replace Claude Desktop's policy, including the sandbox.
4. **Cover other settings sources.** If Code sessions receive server-managed settings or a Claude apps gateway's `code` settings, add the hooks there as well. Those sessions follow such settings by default.
5. **Cover SSH hosts.** In an SSH remote session, Claude Code on the host doesn't read the device's managed settings. A hook that has to run in every remote session needs managed settings deployed on the host in the same way. Plugin hooks in an SSH session run on the remote host, within limits.
6. **Protect hooks that check output.** In Claude Desktop 20.24353.0 or later, a user may send a message while a shell command is running in a Code session. A `PostToolUse` hook can then run before the command ends and receive no output. This entry in the managed settings prevents it:

```json
{
  "env": {
    "CLAUDE_CODE_DISABLE_BACKGROUND_TASKS": "1"
  }
}
```

7. **Review the Enterprise Admin Console.** From Claude Desktop 19.56994.0, the console's Claude Code settings can add hooks to local Code sessions. They can also turn off your plugins' hooks in those sessions.